During a code review, Tomasz notices that a junior colleague's Mac video app for property viewings keeps everything in one object: whether the call is connected sits beside what each window is currently drawing. He wants a published recommendation to cite in his comments.

He can cite the Zoom plugin in Anthropic's knowledge-work-plugins repository. This partner-built plugin gives design guidance for Zoom Video SDK macOS apps, and one item reads: "Separate render state from transport/session state." Render state concerns what views and windows display, while transport/session state concerns the connection and the video session itself.

The plugin's architecture reflects the split. View/window render state appears as its own component, driven by the Session Coordinator, which is the part that calls the Zoom Video SDK and receives its delegate/event stream. Tomasz can ask his colleague to hold the two kinds of state apart in the same way.